# Rollout proposal: label checks in three phases

This proposal covers adding Microsoft Purview sensitivity label checks to Inference hooks, which are available to Claude Enterprise organizations only. File checks are in beta.

**Phase 1: write the rule.** The **Turn on file checks (beta)** setup step has us add file rules to our AI security server, the endpoint that returns verdicts. One of them reads `file.sensitivity_labels.type` in each file frame. Anthropic supplies the answer, and mapping it to allow or deny is up to us.

The open question is `unreadable`. Denying it would refuse unlabeled old Office files, damaged files and files with any other `unreadable` reason. It would also refuse encrypted newer Office files and PDFs needing a password or key when they have no readable label. Allowing it leaves a gap, since a person can cause that answer.

**Phase 2: observe.** We note the current **Mode**, set it to **Shadow mode** under **Failure handling**, and turn on **Enforce verdicts**, without which no prompts flow to the server. Real traffic then gets real verdicts, but requests continue to the model whether the server denies them or can't be reached. If **Validate tool calls** is on, tool call frames arrive and no call is blocked. There is no shadow mode for files alone, so prompts go unblocked during this phase too. One exception applies with **Check files** on: a few files are still refused, for example if Anthropic can't read our organization's settings.

The records from this phase show how many ordinary files a deny on `unreadable` would have refused.

**Phase 3: enforce.** Switching **Mode** to **Allow the request** or **Block the request** takes us out of shadow mode. With enforcement on, denies block again.